A tutoring-schedule app's agent runs its tools on the company's own server. The developer wants to move from `claude-sonnet-4-6` to `claude-sonnet-5-6` and wonders whether the server side must be rebuilt, or whether the newer model is even allowed there.

In Claude Managed Agents self-hosted sandboxes (beta), the model is configured on the agent; the `self_hosted` environment has no model setting. Every Claude model available in Managed Agents is supported:

- `claude-fable-5-2`, `claude-fable-5-1`, `claude-fable-5`
- `claude-mythos-5-2`, `claude-mythos-5-1`, `claude-mythos-5`, `claude-mythos-preview`
- `claude-opus-5-6`, `claude-opus-5-5`, `claude-opus-5`, `claude-opus-4-8`, `claude-opus-4-7`, `claude-opus-4-6`, `claude-opus-4-5-20251101`
- `claude-sonnet-5-6`, `claude-sonnet-5-5`, `claude-sonnet-5`, `claude-sonnet-4-6`
- `claude-haiku-5-5`, `claude-haiku-4-5-20251001`

Both of her models are on the list, so the choice is made on the agent rather than on the environment.